Ten minutes was the build time that Michael Carpenter of Twilio reported for a full AI voice agent able to take pizza orders, with call recording, transcription and confirmation by SMS. He gave a second figure for a self-service interactive voice response (IVR) system: one pass and 5 minutes, where the job had previously needed several iterations. Both results came from the development system he created with Claude Code, the Feature Factory.